`node-cron` is the package that schedules the warehouse export in the usage reporting guide of the Zoom plugin for Claude. The cron expression `'0 1 * * *'` runs the job at 1 AM daily. Each run subtracts 24 hours from the current time, keeps the date part of the ISO string, and passes that date to `exportToDataWarehouse` as both `from` and `to`.

```javascript
const cron = require('node-cron');

cron.schedule('0 1 * * *', async () => {
  const yesterday = new Date(Date.now() - 24 * 60 * 60 * 1000);
  const from = yesterday.toISOString().split('T')[0];
  const to = from;

  await exportToDataWarehouse(from, to);
  console.log(`Exported data for ${from}`);
});
```